**Q: I've had the same hotmail.com address forever, and I'd love to hook it up to Claude with the Microsoft 365 plugin. Can I, or does it have to be a company login?**

It depends on your Claude plan. On the Free, Pro, Max, and Ultra plans, the Microsoft 365 plugin can connect either kind of account: a personal account (outlook.com, hotmail.com, or live.com) or a work or school account, in the form you@yourcompany.com. Your hotmail.com address counts as a personal account, so it can be connected on any of those four plans.

Team and Enterprise plans are different. They support work or school accounts only, so a hotmail.com, outlook.com, or live.com address is not supported on them.